**Q: What do I pass in the Anthropic Python SDK to switch on compaction?**

Use the beta Messages endpoint, `client.beta.messages.create`, with two beta flags and a `context_management` edit of type `compact_20260112`. This is how the Claude Cookbook guide "Cost Optimization on the Claude API" (August 9, 2026) enables it, where `SONNET` is the notebook's constant for its Sonnet model:

```python
r = client.beta.messages.create(
    model=SONNET,
    max_tokens=4096,
    system=system,
    tools=TOOLS,
    messages=messages,
    betas=["context-management-2025-06-27", "compact-2026-01-12"],
    context_management={"edits": [{"type": "compact_20260112"}]},
)
```

Enabling the edit does not mean it will run. Compaction has a 50K trigger floor, and the guide's loop peaked at about 15K, so the edit was armed but never fired there.